**Q: We spin up new Anthropic workspaces fairly often. If our federation rule has `applies_to_all_workspaces` set to true, I assume it covers the new ones without anyone editing the rule?**

That's right. With `applies_to_all_workspaces` true, a federation rule (the rule that binds an external OIDC identity to Anthropic) is enabled for every workspace in the organization, including ones created after the rule.

The flag also means `workspace_ids` is ignored at exchange time. That list may still be non-empty, so when you read the rule through the `anthropic_federation_rule` data source in the Anthropic Terraform provider, don't treat the listed IDs as a limit. The target service account must still be a member of the workspace the token is scoped to; it is implicitly a member of the default workspace.